**Q: My Claude Managed Agents session uses subagents, and several of them call my custom tools. I figured the SDK runner would execute those in parallel, but they seem to queue up. What's going on?**

Queuing is the normal behavior. The session tool runner in the Python, TypeScript and Go SDKs, which executes custom tool calls in your application, runs them one at a time. It does serve subagents, but their calls wait their turn like any others.

When you use subagents or async tools (where the session can stay `running` while a call is outstanding), raise the runner's `max_concurrent_calls` setting. Do that only if your tools can overlap, meaning two calls executing at the same moment won't interfere with each other.